Restocking flour and sugar is the job of a bakery's ordering helper, which has Claude move through a wholesaler's ordering screens with mouse and keyboard. The developer's goal is zero interruptions from the first click to the final "Pay now" button.

The computer use tool on Claude Platform (`computer_toolset_20260801`) can drive those screens, but some steps call for a person. A suggested precaution is to ask a human to confirm any task requiring affirmative consent, such as accepting cookies, completing financial transactions or agreeing to terms of service. Decisions that might result in meaningful real-world consequences get the same treatment.

The developer's application executes every call, so it is the place to add the pause. The helper can fill the cart alone, then hold the cookie banner, the wholesaler's terms and the payment step until the bakery's owner approves each one.